**Fast mode and usage credits**

Fast mode in Claude Code was changed in version 2.1.221, released August 4, 2026, to handle exhausted usage credits visibly. When usage credits run out in the middle of a session, fast mode reports it on the stream. Before the change, the same situation failed silently.